**Writing descriptions and code for commerce-agents**

A contributor describing a skill in anthropics/commerce-agents names the class of request it handles and leaves sample utterances out. For a tool, the description states when that tool applies, and any example is kept schematic. On the code side, the web apps use TypeScript and Next.js, while the Python code targets 3.11+ with type hints, `pydantic` schemas, `pytest` and `ruff`. These expectations are recorded under "Conventions" in the repository's CLAUDE.md.